The product manager of a small team has a written spec for an app, and every meeting about its look stalls on the first idea someone sketched. She wants several distinct options to place next to each other before anyone commits.

The phase 2 planning prompt in "How We Claude Code", a workshop sample in Anthropic's cwc-workshops repository, is written to produce several options at once. After telling the AI to read the phase 1 spec, it asks:

```
Explore 4 different designs, and create a set of HTML files with important screens for each.
```

The request covers 4 designs, each with HTML files showing its important screens. The workshop README describes the result as four divergent visual design directions, each rendered as static HTML mockups for side-by-side comparison. In the sample, the spec is for a no-account, link-based bill-splitting app.